Before a ticket-resale marketplace switches its listing moderator to zero retention with safety records in its own bucket, the developer blocks out time to renegotiate throughput and update the per-request cost model.

Neither task is needed for Enterprise Frontier Safeguards (EFS), the beta Zero Data Retention offering for eligible organizations. Anthropic doesn't charge for EFS, and EFS leaves API pricing, rate limits, and model behavior as they are.

The new cost appears on the cloud provider's invoice. EFS writes Sealed Safety Data (encrypted prompts, responses, and model reasoning) to a bucket that the marketplace owns, and the provider bills for that storage as usual, including reads, writes, and data egress. The developer adds a storage line to the budget and leaves the Claude API line unchanged.